# Design note: routing inputs for a Claude Code `spawn-runner` hook

In a Claude Code self-hosted environment (public beta on Team and Enterprise plans) with on-demand runners, the orchestrator passes each spawn request to the `spawn-runner` hook as environment variables. Several of them help decide where a runner should go.

**By repository.** `CLAUDE_RUNNER_PRIMARY_REPO_URL` is the URL of the session's first git source, which lets the hook choose a runner with that repository pre-warmed. `CLAUDE_RUNNER_PRIMARY_REPO_REVISION` carries its branch, SHA, tag or full reference name. To route on a secondary repository, parse `CLAUDE_RUNNER_REPO_SOURCES`, a JSON array of `{url, revision}`. Each is empty when no such value exists.

**By account.** `CLAUDE_RUNNER_ACCOUNT_ID` supports per-account routing, quota and chargeback. `CLAUDE_RUNNER_ACCOUNT_EMAIL` is personally identifiable information and stays out of logs.

**By origin.** `CLAUDE_RUNNER_POOL_ID` is the `ccpool_...` ID of the environment to join. `CLAUDE_RUNNER_CORRELATION_ID` echoes the ID supplied at session create, linking the work order to the creating request.

**Values that may be unset.** Read these three with a default:

```bash
size="${CLAUDE_RUNNER_META_SIZE:-}"
surface="${CLAUDE_RUNNER_CLIENT_PLATFORM:-}"
reason="${CLAUDE_RUNNER_SPAWN_REASON:-}"
```

`CLAUDE_RUNNER_META_<LABEL>` holds a label named with `--hook-label`. The platform value identifies the creating surface, such as `web_claude_ai`, `desktop_app`, `ios` or `scheduled_trigger`. The spawn reason, for instance `runner_lost` or `resumed`, needs Claude Code v2.1.318 or later on the orchestrator.

**Requests without a session.** Setting `--min-idle` produces pre-warming requests, which boot a standby runner that registers unbound and claims queued work as a fixed-fleet runner does. Both `CLAUDE_RUNNER_SESSION_ID` and `CLAUDE_RUNNER_SESSION_UUID` are empty, the platform is unset, and `CLAUDE_RUNNER_ATTEMPT` is `0`. That counter exists for logging and can be `0` on session requests too.